Ten seconds, five seconds and one second are the rate limits that the partner-built Zoom plugin's `zoom-meeting-sdk-web-client-view` skill records for Zoom Meeting SDK Web Client View, the full-page embedded meeting driven by the `ZoomMtg` object. The longest, 10 seconds, applies to two methods separately: `join()` and `callOut()`. The 5-second figure covers muting or unmuting everyone through `muteAll()`. The shortest, 1 second, belongs to `mute()`.